**The plugin configuration dialog in Claude Code: when it opens**

The configuration dialog collects the values that a plugin declares in its `userConfig` manifest key. Two user actions in a Claude Code session open it, each under its own condition. Installing the plugin with `/plugin` or `/plugin install` opens it when an option marked `required` has no `default` value and isn't set yet. Enabling the plugin from the **Installed** tab in `/plugin` opens it when any option at all isn't set yet.